**A mod's `Image` inside tmux**

A mod's `Image` began drawing inside tmux in Claude Code 2.1.310 (October 23, 2026). Before that release, only its `alt` text appeared there. The improvement came with conditions: tmux needs both `allow-passthrough` and `focus-events` on, and the supported terminals were listed as kitty, Ghostty, and iTerm2 3.5+ with fullscreen rendering.